A purchasing assistant at a fabrication plant sees that a supplier has missed the bid deadline and wants to nudge them without writing the reminder from scratch.

For each supplier past due, the supplier-quote-request skill in the Claude for Manufacturing plugin drafts a chase, which is a follow-up email for the buyer to send. It appears between delimiters:

```
=== SUPPLIER CHASE — SENDABLE — VEND-5141 Example Metalworks ===
…
=== END ===
```

The chase restates the event reference, the package, the original due date and a new date. The buyer chooses that new date, so the skill has Claude ask for it or leave a blank to fill.

`SENDABLE` means ready for the buyer to send, never that anything was sent. The chase is therefore recorded as drafted, and it is recorded as chased only when the buyer says they sent it.